While tidying his home directory, Olu, a game developer, finds a small `.lock` file with a number for a name under `~/.claude/ide/`. He also wonders what the `claude` command has to prove before VS Code accepts its connection.

Both questions have one answer. The Claude Code VS Code extension runs a local MCP server named `ide`, which the Claude Code CLI uses to connect to the editor. Each activation of the extension generates a fresh random auth token and writes it to a lock file at this path, where `<port>` is the server's port:

```text
~/.claude/ide/<port>.lock
```

To connect, the CLI must present that token as the `X-Claude-Code-Ide-Authorization` header. Olu has no password to set, because users don't configure this server, and each activation generates a new token.